**Worked example: the time cost of rejection notes in an Armanino audit**

Armanino's first AI-powered product built with Claude lets auditors request documents from clients, and it went from idea to live production in two weeks. The figures that Anthropic's case study reports for the accounting firm allow a rough sizing of the problem that the tool addresses.

**Reported inputs.** Before the tool, an auditor wrote a rejection email by hand whenever a client sent an incorrect document, and a senior auditor often had to review it. Each rejected item took 10-15 minutes, and 50-75 items were typically rejected per audit.

**Step 1: the baseline per audit.**
- Low end: 50 items × 10 minutes = 500 minutes, or 8 hours 20 minutes.
- High end: 75 items × 15 minutes = 1,125 minutes, or 18 hours 45 minutes.

**Step 2: the expected reduction.** One expected benefit is a 65% reduction in time spent writing rejection notes. Applied to the whole baseline as an illustration, that is 325 minutes at the low end and about 731 minutes at the high end. These per-audit totals are arithmetic on the reported ranges rather than published results.

**Step 3: the scale.** The process repeated across thousands of audits each year, and the expected benefits include thousands of hours saved across the firm annually. Two more expected benefits are 60% less need for follow-up clarifications and 90% of users reporting more confidence when using the AI-assisted feature.

**Reading the headline numbers.** The case study's summary of estimated audit benefits words the 65% figure more broadly, as time spent on manual writing tasks. It lists that figure alongside a 60% decrease in follow-up clarifications needed and 2 weeks from idea to production for new AI-powered tools.